**Q: If Claude keeps getting better, won't a general AI tool eventually do what GC AI does?**

The Claude customer case study on GC AI, a platform for in-house legal teams, takes the opposite view. It says that as Claude's capabilities continue to advance, GC AI keeps building those improvements into deeper, more specialized legal workflows that a horizontal AI tool cannot replicate. "Horizontal" here means a general-purpose tool. By the case study's account, GC AI differs from such tools by embedding a legal department's institutional knowledge, such as approved positions, risk tolerance, preferred language and internal guidance, into the workflows the team already uses. The claim about horizontal tools is the case study's own statement.